**Q: My understanding is that the workbook produced under the initiating-coverage skill has to be a live model, not pasted values. Is that right?**

A: Yes. In Anthropic's anthropics/financial-services repository, the quality checklist for the equity-research plugin's initiating-coverage skill requires a fully linked XLS financial model. Its wording is "All numbers flow (change assumption → entire model updates)". Four more functionality checks accompany that one. The DCF (discounted cash flow valuation) must link to the assumptions and projections. The workbook must contain no circular references or errors. All important cells and ranges must be named. Finally, the sensitivity tables must work dynamically.